**Q: What's the fastest way to get something running that issues Cobrowse tokens?**

Use Zoom's official auth endpoint sample, as the quick start in the zoom-cobrowse-sdk skill does (the skill is in the partner-built Zoom plugin in `anthropics/knowledge-work-plugins`). The Zoom Cobrowse SDK needs JWTs generated by a server-side endpoint, and the sample provides one. Clone the repository, install dependencies, write a `.env` file holding your SDK Key, your SDK Secret and the port `4000`, then start the server:

```bash
git clone https://github.com/zoom/cobrowsesdk-auth-endpoint-sample.git
cd cobrowsesdk-auth-endpoint-sample
npm install

# Create .env file
cat > .env << EOF
ZOOM_SDK_KEY=your_sdk_key_here
ZOOM_SDK_SECRET=your_sdk_secret_here
PORT=4000
EOF

npm start
```

The SDK Secret signs the tokens and must never be exposed client-side.